**The Route B container image in Binder Gauntlet**

The container image for Binder Gauntlet's Route B on Kubernetes, the route that runs GPU steps as batch jobs, holds the design tools from section 4 of the guide, their weights, `bash` and `tar`. It must be pullable from the namespace used for the run. Building it falls to whoever administers the compute, with each tool's own repository serving as its install guide. Weights are added at build time so that no job downloads anything. The user's `TOOLS.md` records what the image contains and how each tool is called inside it.